**`BetaManagedAgentsAgentMessageContentBlock::Text`**

`Text` is the content block variant that holds the agent's written words in the Rust SDK for Claude Managed Agents (beta). Blocks of this type appear in `message.content` of an `AgentMessage` event read from the session stream. The string itself is the `text` field of the matched block, and `if let` skips blocks of any other variant.

```rust
// Event = BetaManagedAgentsStreamSessionEvents
// Block = BetaManagedAgentsAgentMessageContentBlock
Event::AgentMessage(message) => {
    for block in message.content {
        if let Block::Text(block) = block {
            println!("{}", block.text);
        }
    }
}
```